Marcus, a finance operations lead, keeps a sticky note with the sentence he types to his agent every time: compile yesterday's orders into a report file. He wants that opening instruction stored with the agent's setup so nobody has to type it.

In Claude Managed Agents, a beta feature of the Claude API, a deployment binds an agent to what it needs to run autonomously, and initial events are one of those pieces. The deployment's `initial_events` field is an array, and it can hold a user message event. Marcus's note would look like this:

```json
"initial_events": [
  {
    "type": "user.message",
    "content": [
      {
        "type": "text",
        "text": "Compile yesterday's orders into report.md."
      }
    ]
  }
]
```

The event's `type` is `user.message`. Its `content` is itself an array, here with one block whose `type` is `text` and whose `text` field holds the instruction.